**I run security for three linked Claude Enterprise organizations. Who do I ask for sign-out keys, and how many?**

You need three, one from each organization's primary owner. An Enterprise Admin API key with the `write:members` scope works only in the organization where it was created, so every linked organization needs its own, and that organization's primary owner is the person who creates it.

Ask for `read:members` on the same key as well if responders will start from an email address. The beta sign-out endpoint, `POST /v1/organizations/users/{user_id}/sign_out`, takes a member ID, and looking that ID up by email requires the read scope.

Get the keys created before you need them, rather than in the middle of an incident.